**Where each kind of file goes in a custom skill**

When assembling a custom skill for Claude, the type of material decides where it belongs. Logos and templates go in `assets/`. Modular Python or JS code goes in `scripts/`, and the unit tests for that code go in `tests/`. Documentation beyond the main file goes in `REFERENCE.md`. Not every skill needs all of these: in the Claude Cookbook's example, `financial_analyzer/` has scripts and tests, while `brand_guidelines/` has a reference file and assets. Both folders contain SKILL.md, the one file common to every skill in the Cookbook's recommended directory structure.